**`fallbacks` on follow-up turns**

`fallbacks`, when sent again on later turns, lets sticky routing skip the first model. This is a way to control spend in server-side fallback, the beta Claude API feature that retries refused requests on another model. The skipped attempt is not billed, so the application avoids paying for a try that is likely to be declined. One consequence follows: a turn that sticky routing served gets no fallback credit, the credit that the API otherwise applies to a fallback attempt.